**Marking who speaks in an MCP sampling conversation**

A server that sends a conversation to the client's language model through Model Context Protocol (MCP) sampling has to mark each message's speaker and supply its data. Only two speakers exist, `"user"` and `"assistant"`, and the choice goes in the required `role` field. The data, one block or several in an array, goes in the required `content` field. This example uses the array form:

```json
{
  "role": "assistant",
  "content": [
    { "type": "text", "text": "The message content" }
  ]
}
```

Protocol version `2026-07-28` deprecates sampling, so new implementations are advised against adopting it.